The `state` field of a commerce-evals case (commerce-builder plugin, anthropics/commerce-agents) holds the case's preconditions: products already seen, the cart, memory facts, and the staged queue. The runner loads it into the session state and the memory store before the turn.

```json
"state": {"seen_products": ["..."], "cart": [...], "memory": [...], "staged_changes": [...]}
```

Because preconditions live there, `turns` is one message unless the behavior under test is carrying state across turns. Earlier turns have no other use.